An audit job that only looks at the IP allowlist of a Claude Console organization has a wide choice of credentials for the beta Admin API endpoints. It can run on a service account key or personal key, provided the linked account holds the admin role and the key has no workspace scope, or on a Console Admin API key, or on an `org:admin` access token. Once the job needs to write a new list, the choice narrows to an access token.